**Q: The Xsolla AI Toolkit mentions both "Login" and "NewID". Two different products?**

They are two names for one thing. The login-setup skill in the Xsolla AI Toolkit, a plugin in the Claude marketplace, integrates Xsolla Login, also known as NewID. Xsolla Login is the player identity layer, and it issues JWTs (JSON Web Tokens) for four consumers: the Store, Pay Station, webhooks and the partner's own backend. The skill's coverage includes Publisher Account configuration. Changing the look of the Login widget belongs to a separate skill in the same plugin, login-styling.